A freelancer who manages ads for a dental practice notices that the ad platform reports far fewer appointment bookings than the front desk records. Either visitors drop off somewhere or the tracking is broken, and he needs to find out which. The Adspirer plugin on the Claude marketplace offers both checks, according to its listing. Conversion-funnel diagnosis looks at the steps that lead to a conversion, the action an ad aims for, such as a booking. Conversion-tracking audits examine how conversions are recorded, and Adspirer runs them across GA4 (Google Analytics), Tag Manager and the Meta Pixel. The plugin's tool list includes `audit_conversion_tracking`. He can have the tracking setup audited and the funnel diagnosed with the same plugin.